An `AADSTS` error at sign-in, after a manifest that built cleanly, can come from a malformed scope in the Claude Office add-in's configuration. The build script `build-manifest.mjs` lets any non-blank scope string through and checks only that the Entra app ID accompanies it. Neither value can arrive through extension attributes or the bootstrap endpoint, since NAA has to be initialized with them before those layers are reachable. The two manifest-only keys are `entra_scope` and the `graph_client_id` that it depends on.